"Failed: 403" is all that Greta's log says. She automates reports for a nonprofit, and her request for the contents of a Claude Tag Bundle is being refused. Her script records only the HTTP status, so she cannot tell which refusal she hit.

The Claude API's beta Get Bundle Plugins endpoint, which lists the identifiers of the Plugins in a Bundle, has four specific errors that all share status 403. The distinguishing code, such as `api_key_scope_missing`, is the value of `error.details.error_code` in the response body. Greta can extract it with `jq`:

```bash
curl -s https://api.anthropic.com/v1/organizations/claude_tag/bundles/$BUNDLE_ID/plugins \
    -H 'anthropic-version: 2026-10-21' \
    -H 'anthropic-beta: experimental-claude-tag-2026-10-21' \
    -H "Authorization: Bearer $ANTHROPIC_API_KEY" \
  | jq -r '.error.details.error_code'
```

Logging that value beside the status tells her which of the four errors occurred.